A school's technology coordinator keeps an inventory of the add-ons that staff ask to use. A math department head has requested a diagram maker for Claude, and the inventory form has a field for the actions that the add-on provides. The coordinator needs the exact name to enter.

The add-on is Coteach, and its listing in the Claude marketplace has a "Tools" heading with a single entry: `CreateDiagrams`. The name is written as one word, with a capital C and a capital D. It matches the purpose that the listing gives for Coteach, which is helping K-12 math educators create classroom-ready diagrams directly in Claude. A teacher describes the visual in plain language, and Coteach generates up to four separate math diagrams. The coordinator can record Coteach as the plugin and `CreateDiagrams` as the one tool that its listing names.